A game studio keeps separate Claude Console workspaces for its dialogue-writing tool and its player-support bot. The lead engineer signs in with the `ant` CLI every day, but now she needs to make changes that span both workspaces, and her everyday session doesn't reach that far.

A usual `ant` CLI sign-in works within a single workspace. An admin sign-in carries the `org:admin` scope, and it can make changes across the entire organization. She requests it with the `--admin` flag:

```bash
ant auth login --profile admin --admin
```

The flag is additive: `org:admin` joins the scopes that a sign-in already requests, and those scopes stay in the request. `--profile admin` puts this sign-in under a separate profile named `admin`. She needs the admin role in the organization for the sign-in to work.